**New to evals. Our Claude feature answers from each customer's private documents. Does that change how I set things up?**

Yes, and it should be noted at the very start. Those documents are live external state, in the same category as a database or a search index. For the eval to be reproducible, a flow that depends on such state needs fixtures (fixed test data) or a test instance to run against.

Find out right away whether either one exists, because the answer shapes every later design decision. If the flow can't be run reproducibly because the state its tools read has since changed, the fallback is to stub those tools and grade the model's tool calls and response text.